An alpha of 0.05, two-sided unless otherwise specified, and 95% confidence intervals are the inferential settings for the statistical plan. Descriptive summaries report n (%) for categorical variables and mean ± SD, median, range/IQR, min and max for continuous ones. Age, sex, stratification factors and the baseline value of the primary endpoint are among the covariates fixed in advance. These choices make up 9.4.1 (General Approach), the first of the subsections 9.4.1–9.4.9 that Claude is told to write in full, with detailed methods, by the clinical-trial-protocol skill in Anthropic's anthropics/life-sciences repository.